The discovery guide in the build-connector skill of Anthropic's small-business plugin notes that many business systems can email a report or drop a CSV file on a schedule, whether daily, weekly or monthly. It gives the example need "pull work orders each morning." A scheduled export delivered into a watched inbox meets that need with almost nothing to break. Claude has nothing to connect on its side, since the business owner sets the export up in the tool's own settings.